`@anthropic-ai/sdk` is the npm package that TypeScript applications use to work with Claude Managed Agents. After installation, its default export `Anthropic` is the client class. The Managed Agents methods are grouped under the client's `beta` namespace: `client.beta.agents.create` makes an agent, `client.beta.environments.create` makes an environment, and `client.beta.sessions.create` starts a session.

```bash
npm install @anthropic-ai/sdk
```

```typescript
import Anthropic from "@anthropic-ai/sdk";

const client = new Anthropic();
```